**How to Evaluate and Record a Baseline RAG Pipeline in Python**

Retrieval augmented generation (RAG) lets Claude answer from your own documents by fetching relevant text chunks before it writes a reply. The Claude Cookbook guide "Retrieval augmented generation" (published July 2, 2024) evaluates its baseline, Basic RAG, in Python with the steps below.

**Step 1: Score the two stages separately.** `evaluate_retrieval` tests only the retriever, `retrieve_base`. `evaluate_end_to_end` tests the complete answering function, `answer_query_base`. Both receive the vector database `db` and the question set `eval_data`, but in a different argument order.

```python
avg_precision, avg_recall, avg_mrr, f1, precisions, recalls, mrrs = evaluate_retrieval(
    retrieve_base, eval_data, db
)
e2e_accuracy, e2e_results = evaluate_end_to_end(answer_query_base, db, eval_data)
```

**Step 2: Keep one row per question.** A pandas DataFrame holds each question's precision, recall, reciprocal rank and pass or fail verdict.

```python
df = pd.DataFrame(
    {
        "question": [item["question"] for item in eval_data],
        "retrieval_precision": precisions,
        "retrieval_recall": recalls,
        "retrieval_mrr": mrrs,
        "e2e_correct": e2e_results,
    }
)
df.to_csv("evaluation/csvs/evaluation_results_detailed.csv", index=False)
```

**Step 3: Write the summary.** The averages go into a JSON file labeled with the method's name.

```python
with open("evaluation/json_results/evaluation_results_one.json", "w") as f:
    json.dump(
        {
            "name": "Basic RAG",
            "average_precision": avg_precision,
            "average_recall": avg_recall,
            "average_f1": f1,
            "average_mrr": avg_mrr,
            "end_to_end_accuracy": e2e_accuracy,
        },
        f,
        indent=2,
    )
```

**Step 4: Leave the folder and keys unchanged.** The guide's charting helper, `plot_performance`, reads `evaluation/json_results` by default and demands all five metric keys shown above. A summary that lacks any one of them is dropped with a warning. When every summary is dropped, the helper prints "No valid results remaining after validation." and draws nothing.